Claude Opus 5.5 was measured at several effort levels on 463 problems of Anthropic's SWE-bench Pro subset. At its default `medium` it solved 93.1% for $0.22 per solved task, at `high` 95.5% for $0.30, and at `xhigh` 96.5% for $0.75. The `xhigh` result is level with Claude Fable 5.2 at `high`, which solved 96.3% for $1.39, at a little over half the cost. These subset scores are not comparable to the public leaderboard.